The `retrieve` method under `client.beta.dreams` in the Python SDK returns the current state of a dream, including `dream.status` and `dream.usage.input_tokens`. A dream is an asynchronous Claude Managed Agents job, in research preview, that reorganizes a memory store from past sessions. The polling pattern sleeps 10 seconds, calls `retrieve` with the dream's ID, and repeats while the status is `pending` or `running`.

```python
while dream.status in ("pending", "running"):
    time.sleep(10)
    dream = client.beta.dreams.retrieve(dream.id)
    print(f"status={dream.status} input_tokens={dream.usage.input_tokens}")
```